**Porting an agent to message threads. It currently sends a `compaction` block with the `compact-2026-09-04` header. Keep that, or is there another way to shrink history?**

Remove it. Message threads (Messages API beta, header `message-threads-2026-08-12`) don't support compaction, including compaction on demand. A request with `thread` returns a 400 if it sends a `compaction` block with the `compact-2026-09-04` beta header, and also if it sets the `compaction` parameter.

A thread is append-only, so its earlier turns can't be swapped for a summary. Shrink the history by starting over from one: write the summary in your own code, send it as an ordinary message in a new request with `"thread": {"type": "create"}`, and include `system` and `tools`. The agent then continues from that new response's `id`.